**Our build broke after a minor update of the Anthropic Java SDK. Isn't that a SemVer violation?**

*I always understood that breaking changes only land in major releases, so I'm surprised.*

The package follows SemVer 2.0.0 in general, but it names two kinds of backward-incompatible change that may ship in a minor release. One kind touches library internals: code that is technically public yet was never intended or documented for outside use. The other kind covers changes that the vast majority of users aren't expected to feel in practice. If your code depends on an undocumented internal of `com.anthropic:anthropic-java`, or sits in that small group of affected users, a minor bump can break it within the SDK's stated versioning policy. Start by checking whether the failing code relies on such an internal.